Stopping plugin hooks from running on an SSH host and stopping Claude Desktop from copying them there are separate goals. If the `hooks` directory must not be copied, only the Claude Code managed settings on the user's device are dependable. If the requirement is that a given host never runs a hook from any part of a plugin that Claude Desktop copied, the blocking key belongs in that host's Claude Code managed settings. The keys to choose from there are `disableSideloadFlags`, `disableAllHooks`, and `allowManagedHooksOnly`, with the value `true`.